A solo attorney reviewing a memo about a client's removed photography portfolio sees several legal authorities cited. He has to decide how much to trust them, and he worries that a thin spot in the research may have been padded with a made-up case.

The memo came from the takedown skill in the ip-legal plugin of Anthropic's claude-for-legal repository, which drafts and triages DMCA notices. The skill tells Claude not to invent citations. Any cites it includes are source-tagged and flagged for verification, and the rule is "no silent supplement": authorities are not to be added without a tag and a flag.

According to the plugin's README, source tags show which citations came from a research tool and which need checking. The attorney can use the tags to plan his cite-check, and he still verifies the flagged authorities before relying on them.